The Messages API and Managed Agents treat adaptive thinking differently. Adaptive thinking is the Claude mode that decides per request whether to think and for how long. Managed Agents always runs with it. The Messages API has it on by default, and for a model where it is off by default, the request enables it with `thinking` set to `{"type": "adaptive"}`. This Python SDK call sets it explicitly, so the same request also works on models that think only when asked:

```python
client = anthropic.Anthropic()

response = client.messages.create(
    model="claude-opus-5-6",
    max_tokens=16000,
    thinking={"type": "adaptive"},
    messages=[{"role": "user", "content": "Why does this date bug appear only in some months?"}],
)
```